**SRE here. I want to build an incident-response agent in the Agent SDK workshop. Is there anything ready-made for alerts, metrics and runbooks?**

Yes, the `ops` tool category targets SRE and incident response. In the Agent SDK workshop (anthropics/agent-sdk-workshop), categories are groups of pre-built tools, and `ops` has five: `get_service_status`, `query_metrics`, `get_recent_alerts`, `search_runbooks` and `read_runbook`. It reads from `services.json`, `alerts.json` and `runbooks.json`.

Turn it on in the breakout's Python `config.py`:

```python
TOOL_CATEGORIES = ["ops"]
SUBAGENTS = ["procedure_runner"]
```

The second line is optional. It adds `procedure_runner`, a pre-built helper agent that walks through checklists step by step and needs the `ops` category to have something to work with.